**The email looks a little different after it opens in the mail app**

An email previewed in a Claude conversation may not look identical once it lands, pre-filled, in the phone's email app. Android mobile apps can apply slightly different formatting than Claude does, and the same holds for other content such as texts or events. Nothing is locked at that point: changes can be made in the receiving app before the item is sent or saved. This is known behavior of the app integrations in Claude for Android.